**Q: How do I tell Anthropic where to send Claude's API-side OpenTelemetry spans? I looked for an SDK option and found nothing.**

API spans (beta) go to destinations, and a destination is added through the Admin API or the Console. On Claude Platform on AWS, you add it through Amazon's gateway with SigV4 and IAM, or in the Console. These spans cover the Messages API and Managed Agents.

Check your platform first, because API spans exist only on the Claude API and Claude Platform on AWS. On Amazon Bedrock, Google Cloud Vertex AI and Microsoft Foundry, tracing is limited to SDK spans, which the SDKs emit inside your application. SDK spans are in beta on all five platforms.